The Finance Toolkit plugin in the Claude marketplace covers several kinds of financial data and measures, according to its listing. Three are given without a count: financial statements, historical prices and analyst estimates. Four come with numbers: 80+ fundamental ratios, 30+ technical indicators, 20+ risk and performance metrics, and 50+ macro and fixed income indicators. The listing presents all of these as included in the 200+ financial metrics that the plugin gives AI assistants.